Before assigning any work, a product manager for a research interview tool has to decide where recordings of Zoom calls should end up. One colleague wants files on the laptop, another wants them stored online, and a third wants to process individual video frames. The Meeting SDK guide for Windows in the partner-built Zoom plugin (anthropics/knowledge-work-plugins) treats these as three different kinds of recording. Local recording saves the meeting's video and audio as MP4 files on the local disk. Cloud recording is saved to Zoom's cloud storage. Raw recording gives direct access to raw frames and has its own guide, `raw-video-capture.md`. The first colleague's request therefore points to local recording through `IMeetingRecordingController`, the second to cloud recording, and the third to raw recording.